Brex, the financial platform for corporate cards, spend management, banking and travel, uses Claude in Amazon Bedrock to automate expense work. Anthropic's case study on Brex reports that Claude helps the company automate 75% of expense transactions. The same study says this automation saves Brex customers 169,000 hours per month on expenses and accounting.